**Q: We reach Claude through a cloud platform and want to offer zero data retention to our customers. Where do we begin?**

Start with your account team. If you use Claude through a cloud platform and plan to offer zero data retention (ZDR) to your end customers, the customers who use Claude through your product or platform, first ask your account team whether you can.

Get that answer before you plan around the offer. ZDR connects to the setup of user profiles, which let Anthropic tell each end customer's traffic apart. For ZDR in promptable offerings on certain models, that setup involves accepting terms, checking end customer eligibility, and splitting traffic into workspaces.